**Must it be an `sk-ant-admin` key to list our organization's members?**

*I remember Anthropic's Admin API taking admin keys and nothing else. Is there also a special env var for them?*

Most Admin API endpoints accept either of two API keys: an Admin API key (`sk-ant-admin...`), which organization admins create in the Claude Console, or an organization-scoped API key linked to a user or service account. No special variable is involved. The default SDK client and the `ant` CLI read either one automatically from `ANTHROPIC_API_KEY`:

```bash
export ANTHROPIC_API_KEY=sk-ant-admin...
```

Mind the exceptions. Service accounts, federation issuers and federation rules reject API keys and require an `org:admin` OAuth token, as do requests that create, change or delete a telemetry destination. Workspace-scoped keys fail on Admin API endpoints, apart from `GET /v1/organizations/me`.